**Will moving to Linux cost the daily workflow?**

Ravi leads a small team and juggles several tasks at once in Claude Code Desktop on Windows. He reviews changes visually, watches the state of his pull requests, and asks quick questions on the side. His repository is moving into a WSL 2 distribution, and he worries that running Claude there means giving these habits up.

A WSL session, where the Code tab runs Claude Code inside the distribution, keeps them. These features all work:

- parallel sessions
- side chats
- visual diff review
- branch and pull request status
- worktrees

They are backed by the git and the toolchain installed in the distribution, so `git` has to be present there. Ravi should still expect some gaps. Plugins aren't available in WSL sessions, and a session may lack the integrated terminal, connectors, or both.